**Q: I thought each self-hosted Claude Code runner stuck to one person, yet one of ours handled Slack requests from two different teammates. Bug?**

That's expected behavior. A runner in a Claude Code self-hosted environment (public beta on Team and Enterprise plans, off by default) locks to one owner, and an owner isn't always a person. For a session a user starts, the owner is that user's account. Claude Tag channel sessions run with no user account attached, so their owner is the Claude Tag agent that started them, whoever sent the Slack message.

A runner locked to that agent therefore serves sessions that different people started when it runs with `--capacity` (concurrent sessions) above one, or with a positive `--drain-grace-sec`, which keeps it polling after its sessions finish.